**`increase_requests.approve` and `increase_requests.deny` (Anthropic Python SDK, beta)**

`approve` and `deny` on `client.beta.organization.spend_limits.increase_requests` decide a spend limit increase request in the Anthropic Python SDK. Both beta methods take `spend_limit_increase_request_id` followed by `**params`. `approve` sends POST /v1/organizations/spend_limit_increase_requests/{spend_limit_increase_request_id}/approve and returns `IncreaseRequestApproveResponse`. `deny` sends a POST to the same path ending in /deny and returns `BetaSpendLimitIncreaseRequest`.

```python
client.beta.organization.spend_limits.increase_requests.approve(
    spend_limit_increase_request_id, **params
)
client.beta.organization.spend_limits.increase_requests.deny(
    spend_limit_increase_request_id, **params
)
```